A winner of the Claude Code Hackathon is among the featured speakers in Anthropic's webinar "Claude Code for Healthcare: How Physicians Build with AI." He practices cardiology at Cliniques de l'Europe, and Anthropic cites him as a healthcare professional who makes clinical applications with Claude Code. This cardiologist is Michał Nedoszytko, MD, PhD.